**Test connection** is the check to run before saving an AWS profile setup in Claude Desktop on 3P (19.9903.0 or later) for Claude Platform on AWS. In the window at **Developer > Configure Third-Party Inference…**, first complete the connection fields and add at least one entry under **Models**, such as `claude-sonnet-5-5`. Once the test passes, click **Apply Changes**, followed by **Save & Restart**. Other devices get the same setup from a file: reopen the window, click **Export**, and deploy the result with MDM.